Two engineers at a game studio are splitting up the job of letting a Claude agent query the build-status MCP server on their internal network. One manages the Anthropic account, the other runs the infrastructure, and neither is sure which tasks belong to whom.

MCP tunnels on Claude Platform (research preview, access by request) route traffic to MCP servers in a private network, and a deployment divides into two sides.

The Claude Console side covers creating the tunnel, registering a CA (certificate authority) certificate, retrieving the tunnel token, and attaching the upstream MCP servers, meaning the servers the tunnel routes to, to an agent.

The other side is the tunnel stack, which runs inside your network and is deployed with either Helm or Docker Compose. The account owner can take the Console tasks while the infrastructure engineer picks one of those two deployment methods and runs the stack.